**Thinking on Claude Platform: the setting, the blocks, and the space they take**

Thinking is the step in which Claude reasons through a problem before it commits to an answer. The developer has a say in how much of that reasoning can be seen. The feature, including its use with tools, is stable on the Claude API, Amazon Bedrock, Claude Platform on AWS, Claude Models on Google Cloud, and Microsoft Foundry.

A request configures it through the `thinking` field. The meaning of a value depends on the model: each Claude model has its own behavior for each value, and defaults govern how thinking is displayed. A setting that was tested on Claude Opus 4.7 therefore deserves a fresh check before it is used on Claude Sonnet 4.6. In a tool loop, the thinking types differ in where reasoning occurs:

- Adaptive thinking reasons before the first tool call when the request calls for it, and after a tool result when the result calls for it.
- Extended thinking, which is deprecated, always reasons before the first call, and reasons after a tool result only with a beta.
- `"between_tools"` produces no reasoning, although progress updates come back with text after a tool result.
- `"disabled"` produces no thinking.

Reasoning reaches the application as content blocks, and a response can hold two types, `thinking` and `redacted_thinking`. Code that recognizes only the first type causes trouble in a tool loop. If it returns the `thinking` blocks and discards the `redacted_thinking` blocks, the turn is incomplete and the API can answer with a 400 error.

Thinking also occupies room. It counts against the context window, so an estimate of how much a conversation can hold has to include Claude's reasoning as well as the messages, tool calls, and tool results.